A support-ticket summarizer on the Claude API has five pending code diffs meant to make it faster. The reviewer wants to know which were tested for quality and which are only suggestions, and the author has been tagging them by gut feeling.

In a measured latency search, where many changes are weighed on an eval, tags follow from each change's status in the options table, which has one row per lever looked at:

| Status | Tag on the diff |
|---|---|
| kept, dropped or can't tell, once the change has met the eval | *measured* |
| kept, dropped or can't tell, before it has met the eval | *quality not checked* |
| not tried | *proposed* |

A kept change that was timed but has not yet met the eval is tagged *quality not checked*. A dropped change that ran on the eval is *measured*, and a skipped idea is *proposed*.